**Q: I'm new to using AI for content and worried everything will sound off-brand. How does Anthropic's marketing team keep Claude's drafts in the company voice?**

Anthropic's Marketing team built custom instructions that encode the company's voice and style guidelines, with the aim that all Claude-generated content aligns with brand standards. Anthropic describes this in its Enterprise AI Transformation Guide as a way to speed up content development across channels while maintaining brand consistency. Its content creators draft blog posts, social media campaigns and product announcements with Claude's assistance, and Anthropic says they finish in hours what previously required days of iteration.